**Timeline: How Claude Design Began**

Claude Design, Anthropic's tool for working with Claude on visual ideas, was built by Nate Parrott, a product designer at Anthropic. He told its origin story in an article dated July 24, 2026, when the product was in beta.

**Fall 2025.** Parrott was the sole product designer on Claude Code for VS Code. He and two engineers were reimagining everything Claude Code does for a friendly interface outside the terminal.

**End of September 2025.** The team shipped the Claude Code for VS Code beta.

**November 2025.** Opus 4.5 arrived, and the Claude Code team began shipping fast and aggressively. The engineers' output rose far above its earlier level while Parrott delivered at his usual pace, so he went looking for a way to catch up.

**The first attempt.** Claude Code runs in the terminal, where everything is text, and Parrott's first approach followed that pattern. He pasted output into Claude, attached screenshots and wrote, "Here's a feature we want to add. Why don't you design it?" By his account the results weren't good. He kept searching for improvements for a month or so as a side project.

**The HTML discovery.** Parrott eventually concluded that Claude is really good with HTML. He prompted it to produce HTML and built a split-view interface around it, with the chat on the left and the output on the right.

**The Labs offsite.** During an idea pitch session at an Anthropic Labs team offsite, every attendee made slides with the tool, often in the middle of the meeting before their own turn to present. Parrott says that session persuaded the Labs team to staff it, which turned Claude Design from a side project into a real project.